# Troubleshooting: Claude Code misbehaves after a configuration change

**Symptom.** The Claude Code command-line interface (CLI) starts acting differently after you edit a setting or add a customization, or it triggers automatic model fallback and you suspect your own configuration.

**Step 1: record the version.** Run `claude -v` (long form `claude --version`) to print the version number. Several CLI flags have minimum versions, so this is worth knowing first.

**Step 2: turn your customizations off.**

```bash
claude --safe-mode
```

Safe mode starts Claude Code with your customizations disabled and sets `CLAUDE_CODE_SAFE_MODE`. Authentication, model selection, built-in tools, and permissions keep working normally, which is how it differs from `--bare`. Some managed configuration stays on, so safe mode doesn't rule that out as the cause.

**Step 3: narrow down the settings.** The `--setting-sources` flag takes a comma-separated list drawn from `user`, `project`, and `local`. Leave one out to see whether the problem follows it:

```bash
claude --setting-sources user,project
```

**Step 4: isolate MCP servers.** MCP servers supply Claude with additional tools. `--strict-mcp-config` skips the ones configured in places such as `.mcp.json`, `~/.claude.json`, or a plugin, and loads those you pass with `--mcp-config`:

```bash
claude --strict-mcp-config --mcp-config ./mcp.json
```

One server can still appear: the built-in `claude-artifacts` server, which Claude uses to publish artifacts, may load unless artifacts are turned off for the session. A managed MCP file (`managed-mcp.json`) has its own rules for what this flag does.

**Step 5: watch each turn.** Add `--verbose` to any of these commands for verbose logging with full turn-by-turn output. It overrides the `viewMode` setting for that session.